**Verifying a header's workspace ID with admin access**

*I hold an Admin API key and a `wrkspc_` ID copied from an `anthropic-workspace-id` response header. What can the Admin API confirm about it?*

Two checks are available. First, compare the ID with the `scope` field on your Developer API keys. For a key scoped to a workspace, `scope` holds that workspace's ID, and keys scoped to the default workspace are no exception. A match shows which keys are tied to that workspace.

Second, send the ID to Get Workspace, authenticating with your Admin API key. If it's the organization's default workspace, the result contains `"name": "Default"`. That's handy because List Workspaces leaves the default workspace out unless you pass `include_default=true`.